CMEK (customer-managed encryption keys) on Claude Platform doesn't encrypt everything with the customer's key. Certain data, such as audit logs and user account data, remains encrypted with Anthropic's key. The features that store this data keep working after CMEK is set up. An organization can turn off some of them, though not all, in **Settings**.